A team that builds a legal-drafting assistant has started linking customers' Claude organizations to its app. The team lead asks two questions before launch: does every Claude API call now need a special header, and is the feature stable enough to depend on?

The feature is Claude Platform OAuth linked billing, which is in beta on the Claude API. Its beta header value is `user-profiles-billing-2026-10-01`. The team doesn't have to add it everywhere, because only requests that send `billing_policy` need it. Requests without that parameter can leave the header off.

On stability, the team should plan for change. Claude Platform OAuth is a Beta Service, meaning prerelease software provided under the team's agreement with Anthropic. Endpoints, parameters and behavior can change during the beta, and the service might not be suitable for production use.